**Doesn't each continuation after `pause_turn` contain the whole turn so far? I'd like to send only the latest one and keep requests small.**

It doesn't. On the Claude API, `pause_turn` is the stop reason for a long server tool turn (web search, for instance) that the API paused, and the response to a continuation request holds new content only. Earlier paused responses are not repeated inside it.

For a turn that has paused three times, `messages` needs all three paused responses, in the order they arrived. A request that drops an earlier one loses the work that it contained, and it can come back with a 400 error. Append each paused response to the history instead of replacing the previous one.